**Q: Reviewing a PR. The session already has the agent toolset, and this Python SDK call is meant to add an MCP toolset. Anything wrong?**

```python
client.beta.sessions.update(
    session.id,
    agent={"tools": [{"type": "mcp_toolset", "mcp_server_name": "linear"}]},
)
```

Yes: it removes the agent toolset. In Claude Managed Agents (beta), a `tools` or `mcp_servers` update is a full replacement, so the one-entry array becomes the session's entire tool list.

Ask for a read-modify-write instead. `GET` the session, add the new entry to the array it returns, and `POST` the whole array back, with `{"type": "agent_toolset_20260401"}` still in it. Treat `mcp_servers` the same way. The update is accepted only while the session is `idle` and has no open workflow run.